`message.content[0].text` extracts just the text that Claude generated from a response in the Anthropic Python SDK. Here `message` is the return value of `client.messages.create`, which is a complex response object with lots of metadata. After a request through an `AnthropicVertex` client on Google Cloud's Vertex AI, you use it like this:

```python
message = client.messages.create(
    model="claude-haiku-4-5@20251001",
    max_tokens=1000,
    messages=[{"role": "user", "content": "What is quantum computing?"}]
)

message.content[0].text
```

The result is clean, readable output instead of the full object with all its technical details.